An upload or deletion made in the Claude Files API while the organization's Compliance API is off leaves no entry in that API's audit trail, and enabling it afterward won't bring the record back. So it has to be on before the trail can be depended upon. Even then, requests that list files or read file metadata go unrecorded by the Compliance API's Activity Feed.